Claude for Financial Services, Anthropic's offering for financial firms, includes credit underwriting work for commercial bankers. It drafts credit memos, underwriting models, financial spreads, and covenant analysis, and it does so in Excel. Anthropic describes Claude's part as pulling spreads, running ratios, and structuring the writeup. The banker owns the credit decision.